Data could be processed anywhere if a Data Processing Agreement names no processing locations, so the standard position is to require that they be disclosed, and they must be acceptable. Alongside that check sit four others: adequate insurance for data processing activities, required security standards or certifications (SOC 2 and ISO 27001 are examples), a term matching the services agreement, and liability provisions that align or at least do not conflict with it. Together they make up the practical considerations in the DPA checklist of the compliance-check skill in Anthropic's legal plugin, which does not provide legal advice.